One command makes up the listed contents of Riskified's beacon plugin for Claude Code, a plugin whose stated purpose is to automate putting beacon fraud detection into merchant storefronts. On the Claude marketplace, the plugin is called Riskified Beacon Integration, and the single command that comes with it is written as follows:

```
/beacon-integrate
```